MEETING_ENDED, MEETING_CAPACITY_REACHED, MEETING_LOCKED and REJECT_BARRIERS are connection errors of the Zoom Meeting SDK for Web, numbered `4004` through `4007`. The Zoom plugin for Claude explains them in its error-code reference. `4004` MEETING_ENDED means an ended meeting cannot be joined. `4005` MEETING_CAPACITY_REACHED means the meeting is full and the host needs to increase capacity. `4006` MEETING_LOCKED means the host must unlock the meeting to allow joins. `4007` REJECT_BARRIERS is an information barriers rejection, and the advice is to contact the admin about policies.